Thinking summaries, the summaries of Claude's reasoning that an app can display, arrive after the reasoning ends on Claude Opus 5.6 and Claude Sonnet 5.6. They therefore don't show progress while either model is still reasoning. An app that displays thinking summaries live should add another progress indicator when it switches to one of these two models.